Tutors come and go each term at a language school, and its staffing app crashes on some leavers: the search for their Claude account comes back empty, so there is nothing to delete.

Offboarding through the Claude Enterprise Admin API has two paths, depending on whether the person ever joined. Start by looking up the member by email.

If a member is found, remove them with `DELETE /v1/organizations/users/{user_id}`, taking the `id` from the lookup response. Their seat, if they had one, returns to the pool. The call needs the `write:members` scope, and members who hold administrative roles cannot be removed through the API.

If the tutor never joined, the lookup returns no member, which explains the empty result. The app should then list the organization's invites, find the person's `pending` invite and withdraw it.